Someone reading an OAuth credential's refresh settings through the Anthropic Terraform provider, currently in public beta, will find no documented fields inside the token endpoint authentication options. Three options appear in the schema documentation for the `anthropic_beta_vault_credentials` data source, which returns the credentials of a vault, and not one of them has an attribute listed. They sit under `token_endpoint_auth` in the `refresh` block of `mcp_oauth`, and their names are `none`, `client_secret_post` and `client_secret_basic`:

```
items.auth.mcp_oauth.refresh.token_endpoint_auth.none
items.auth.mcp_oauth.refresh.token_endpoint_auth.client_secret_post
items.auth.mcp_oauth.refresh.token_endpoint_auth.client_secret_basic
```